`"status": "failed"` marks a `tool_result` as an error in a loop that uses async tools on the Claude Messages API. Use it for a missing input, an unknown tool name, or an exception that a tool raises. The loop then continues. Exiting on the exception would lose Claude's response, along with any late results, meaning the final results of earlier running calls that were already collected. In Python, with `first_result` as your function that handles one call:

```python
try:
    first_results.append(first_result(call.name, call.id, call.input))
except Exception as error:
    first_results.append({"type": "tool_result", "tool_use_id": call.id,
                          "content": f"{type(error).__name__}: {error}", "status": "failed"})
```